**Why does my agent commit before its last advisor check?**

*Claude Haiku 4.5 with Anthropic's coding prompt writes the file and commits, then calls the advisor. Looks backwards to me.*

That order is what the prompt asks for. With the advisor tool (beta), the executor consults a stronger advisor model, and the Haiku coding prompt includes a call for when the executor believes the task is complete. Before making it, the executor is told to make the deliverable durable: write the file, save the result, commit the change. The reason is that an advisor call takes time. Should the session end while the call is running, saved work persists and unwritten work doesn't. The separate rule requiring a consult before the task's first write still applies.